Signing in with Claude (beta) waives any need for the user to be in a Claude organization when the request is limited to basic details. Those details are the identifier for the user's account, the email address, and the name. One exception applies: if the app is limited to the developer's organization, the waiver does not hold, even for a request that asks for only those details.